**How Skills load, and why they differ from Projects**

A Claude Skill is a folder of instructions, scripts and resources. According to Anthropic's guide "Skills explained" (March 5, 2026), Skills reach Claude through progressive disclosure, a design that loads material in stages. Claude begins by scanning Skill metadata, meaning descriptions and summaries, to find relevant matches. The full instructions load if a Skill matches, and any executable code or reference files load only when needed. Anthropic says this architecture allows many Skills to be available without overwhelming Claude's context window.

Claude Projects load differently. A Project provides static reference material that is always loaded, which fits background knowledge meant to inform all conversations about one initiative. A Skill carries procedural knowledge and executable code that arrive on demand, only when relevant, and so it spares the context window.

Anthropic condenses the contrast into two phrases. Projects say "here's what you need to know," offering a knowledge base to work within. Skills say "here's how to do things," offering capabilities that work in any conversation or project.

The guide's sample Google Drive navigation Skill, written for an example company as part of a competitive-analysis research agent, shows what procedural content looks like:

```
## Research Agent Workflow

1. Identify topic category (product, market, customer)
2. Search relevant folder with targeted keywords
3. Retrieve 3-5 most recent/relevant documents
4. Cross-reference with `/Strategy & Planning/` for context
5. Cite sources with file names and dates
```

Each line describes an action, from classifying the topic and running a targeted search to checking against strategy documents and citing files by name and date.